Legacy Zero Data Retention (ZDR) changes how an organization adopts the beta Enterprise Frontier Safeguards (EFS) on Claude Models on Google Cloud (Anthropic managed). An organization with that arrangement uses a new workspace for EFS and selects the **Enterprise Frontier Safeguards** card during workspace creation. The Claude Console doesn't let you pick that card for a workspace that already exists on **Legacy ZDR**.